A contracts specialist needs a vendor agreement brought in line with his team's positions and keeps asking himself how much text to touch for each change.

The `/vendor-ai-review` skill, in the `ai-governance-legal` plugin of Anthropic's `anthropics/claude-for-legal` repository, gives Claude an order of preference. The default is the smallest edit that achieves the playbook position, meaning the team's recorded stance on the term:

1. Replace a word before a phrase, as in "twelve (12)" → "twenty-four (24)".
2. Replace a phrase before a sentence, as in "paid by the Buyer" → "paid and payable by the Buyer".
3. Restructure a subclause before replacing the sentence, for example by adding "(a)" and "(b)" to split a compound condition.
4. Replace a sentence before replacing the clause.

The skill favors small edits because the counterparty can read, understand and accept them faster.